"We're on Google Cloud, so we're covered," says the ticket handed to a developer building a fantasy-sports trade advisor. The design has a quick chat endpoint and a background agent on Managed Agents, and both need Claude to weigh options before recommending a trade.

The ticket is missing a detail, because there are two Google Cloud offerings and they differ for thinking, the reasoning Claude does before it replies. Claude Models on Google Cloud (Anthropic managed) offers thinking through both the Messages API and Managed Agents. Claude Models on Google Cloud (Google managed) lists it through the Messages API alone. All models are covered in each listed combination.

The developer should first find out which offering the company uses. The chat endpoint, built on the Messages API, gets thinking on either one. The Managed Agents part matches the Anthropic managed offering, where thinking is always on.